**I assumed RAINN's CTO was a career nonprofit person who had to be talked into AI. Is that right?**

No. William Bondurant, CTO of RAINN (the Rape, Abuse & Incest National Network), came from large technology companies. He told Anthropic that he came up through America Online in the late nineties and early 2000s, moved on to Amazon Web Services, and then built out the AI network for Facebook. Over that career he had watched the moves from dial-up to broadband and from on-prem to virtualization to cloud, and he saw the leap to AI inside AWS and Facebook. As he put it, "By the time I came over to RAINN, I didn't need any convincing to implement AI."